**When an MCP tunnel's page has no Connect tokens section**

If an existing MCP tunnel's page in claude.ai lacks a **Connect tokens** section, the tunnel comes from the research preview. The same conclusion follows when the page displays **Beta token** or carries a **Beta** badge, and any one of these signs is enough. Before starting the Claude Enterprise Helm setup, the engineer reads "Upgrading from research preview", the procedure written for tunnels of this kind.